**How the function behind `issue_refund` decides**

`issue_refund`, an example custom tool for a Claude Messages API application with async tools, accepts a single input: the refund's ID. When Claude calls it, the application's function looks up the approval for that refund. If the lookup finds none, the function returns a `tool_result` block with `status: "failed"`. A block can't carry both `status` and `is_error`, so this result leaves `is_error` out. The design matters because Claude keeps working while an async call runs and can ask for the refund before it's approved.